Tasting notes for an online wine shop are streamed from Claude, and the developer adds the SDK helper that assembles the finished reply. Guessing that it sits beside the classes already imported, he writes its `use` line under `Anthropic\Messages`, and PHP cannot find the class.

The Anthropic PHP SDK keeps these in separate namespaces. `MessageAccumulator`, which builds a complete message from stream events, lives in `Anthropic\Lib\Streaming`. The non-beta event and delta classes, such as `RawContentBlockDeltaEvent` and `TextDelta`, live in `Anthropic\Messages`. A file that prints text live and also keeps the final message imports from both:

```php
use Anthropic\Lib\Streaming\MessageAccumulator;
use Anthropic\Messages\RawContentBlockDeltaEvent;
use Anthropic\Messages\TextDelta;
```

For streams from `->beta->messages`, the event and delta classes are the `Beta`-prefixed ones in `Anthropic\Beta\Messages`, and the accumulator is created with `MessageAccumulator::forBetaMessages()`.